Planning a week of work, a developer lists what it takes to bring a crossword hint generator from Claude Haiku 3.5 to Claude Haiku 5.5. The draft skips anything about Claude Haiku 4.5, since the product never used it.

Those items apply too, and they come first. From Claude Haiku 3.5 or Claude Haiku 3, Messages API code starts with every change a Claude Haiku 4.5 migration needs. These include recounting tokens, planning for adaptive thinking, removing `temperature`, `top_p`, and `top_k`, dropping assistant prefill (a final assistant turn for the model to continue), and keeping conversations append-only.

Six further areas follow:

- Model ID: `claude-haiku-5-5`, or the Amazon Bedrock ID on that platform
- Code execution: `code_execution_20250825` or later
- Text editor: `text_editor_20250728`
- Stop reasons: `refusal` and `model_context_window_exceeded`
- Trailing newlines kept in tool call string parameters
- A review of prompts